`claude rm` and the agent view double-press are two ways to delete a Claude Code background session, and v2.1.216 made a session deletable when its worktree directory belongs to no git repository. Every earlier attempt had been refused. A directory that was already gone cleared immediately. When files remained, the two routes differed: `claude rm` kept the directory, while the double-press in agent view (research preview) removed it unless another session's records also name it. For a directory created by a hook, the double-press ran your `WorktreeRemove` hook.